**Q: I run a few voice agents on ElevenLabs and I'm tired of switching tabs. Is there a way to work on them from inside Claude?**

Yes. The Claude marketplace has an ElevenLabs listing at claude.com/marketplace/plugins/elevenlabs that connects Claude to your ElevenLabs workspace. Once the connection is in place, you can build with ElevenAgents, the ElevenLabs product for creating AI voice and chat agents, without leaving your chat. The listing sums up its purpose as "Manage your ElevenAgents voice agents in your chat." The page has an "Add to Claude" button, and you need to sign in with ElevenLabs to get started.